Server-side fallback and Claude API message threads (beta) can be used together, provided the `fallbacks` field is handled consistently. Either the create request and all continue requests of the thread include `fallbacks`, or none of them does. A create request starts the thread with the full conversation, and continue requests add only new messages. Sending the field on some turns and omitting it on others within a single thread is not a supported pattern.